Claude Opus 4.5, one of the models that use the beta `computer_20251124` version of the computer use tool, is deprecated on Anthropic-operated platforms. Four models tied to the beta `computer_20250124` version are already retired there: Claude Opus 4.1, Claude Opus 4, Claude Sonnet 4.5 and Claude Sonnet 4. These statuses don't carry over automatically to partner-operated platforms, which set their own retirement schedules. Retirement dates and recommended replacements are on the Model deprecations page, under Deprecation history.